**Q: A colleague told me that Quartr pitches itself as a data layer for institutional finance, with data already structured for AI. Is that how they actually describe it on the Claude marketplace?**

Yes, your colleague has it right. In its Claude marketplace listing, Quartr calls itself "the first-party data layer for institutional finance." The next sentence states the scope and format: "Everything said and published by public companies, structured for AI and delivered in real time." So the company makes three claims about its data: it covers what public companies say and publish, it is structured for AI, and it arrives in real time. These are Quartr's own descriptions of its product.